**Keeping a lasting reference to an RBAC Role**

A script that remembers a role by a label such as "Project Editor" can lose track of it, because Anthropic may rename built-in roles. That label describes the access a built-in role grants, in Anthropic's wording, and the Claude API returns it as `display_name` from `GET /v1/organizations/rbac_roles` (Claude Enterprise organizations only). The value to save for long-term reference is the `id` field.

```json
{
  "id": "rbac_role_016J8xVtKpDq3Wy9ZmN2hR4s",
  "display_name": "Project Editor"
}
```